SEP-1319 is a Model Context Protocol (MCP) proposal, created on 2025-08-08, that defines request payloads separately from the RPC methods that carry them. It leaves the on-the-wire JSON format untouched, meaning that the JSON messages actually exchanged between MCP clients and servers keep their shape. A `tools/call` request, for example, still has a `params` object with a `name` string and an optional `arguments` object. In the specification, that object gains the standalone name `CallToolRequestParams`, but the transmitted message is not altered by the proposal.